During a `/claude-api hillclimb` session, where a Claude-powered app is improved iteratively against a fixed eval, the chat carries only brief, outcome-focused updates such as the latest score and the next change to try. A developer who wants the detailed findings will find them outside the conversation, in two files that the workflow writes: `report.html` and `narrative.md`.